Claude Platform's token counting endpoint, `/v1/messages/count_tokens`, accepts the structured inputs used to create a message and returns an estimate of their input tokens. It carries two data handling statuses. Under HIPAA readiness it is listed as eligible. Under zero data retention (ZDR) it is eligible as well, but that status is qualified, because restrictions apply to Covered Models. The qualification is attached to the ZDR status, and the HIPAA status is listed without it.